An account manager at a small parts maker receives a customer complaint that asks for a response in eight numbered steps. He has never filled one in and needs to know what each step covers.

The format is the 8D, which has eight disciplines. The root-cause-capa skill in the Claude for Manufacturing plugin lists them in its reference as follows:

- D1: Team
- D2: Problem description
- D3: Interim containment
- D4: Root cause
- D5: Chosen corrective actions
- D6: Implement and verify
- D7: Prevent recurrence
- D8: Close and recognize

The skill has Claude draft against this fixed shape, with two exceptions. D6 and D8 stay as structured placeholders, since D6 needs a real-world outcome and D8 needs human sign-off.